Some retailers were scaling AI across thousands of employees and others were stuck in "pilot purgatory": that was the range Anthropic reported after spending the preceding year working with retail organizations at different stages of AI adoption. Its broader assessment was that most enterprise AI initiatives begin strongly and then stall quickly. Both observations come from the claude.com article in which Anthropic announced the Enterprise AI Transformation Guide for Retail.